**Canopy**

Canopy is the app that the agent in riv2025-long-horizon-coding-agent-demo builds. It is a serverless monorepo app with three main layers. The frontend uses React 18/19, Vite 6/7, Tailwind CSS v4 and React Router v7. The backend runs on AWS Lambda (Node.js 20) with an API Gateway HTTP API. Data is stored in Amazon DynamoDB using a single-table design.